Prompt engineering and additional tools are the two lighter options to consider when a Claude support chatbot grows more complex. Prompt engineering means optimizing the prompts to get the most out of them. Adding tools to the prompt, which can include prompt chains, tests whether the required functionality can be reached that way. Both deserve consideration before further layers are added to the application architecture.